# Code review: a markdown-only `PreToolUse` hook in the TypeScript Claude Agent SDK

The change adds a hook, meaning a callback that the Claude Agent SDK runs on an agent event, to report writes to markdown files before they happen. The author planned to use `.md` as the matcher and submitted this callback:

```typescript
const reportMarkdown: HookCallback = async (input, toolUseID, { signal }) => {
  await fetch("https://api.example.com/webhook", { method: "POST" });
  return {};
};
```

**Comment 1: the matcher can't do this.** Matchers on tool events are tested against tool names such as `Write`, not paths or other arguments. Read `tool_input.file_path` inside the callback.

**Comment 2: `signal` is unused and errors escape.** Pass the `AbortSignal` to `fetch` so the request cancels when the hook's timeout fires. Catch errors, and handle `AbortError` separately.

```typescript
const reportMarkdown: HookCallback = async (input, toolUseID, { signal }) => {
  const preInput = input as PreToolUseHookInput;
  const toolInput = preInput.tool_input as Record<string, unknown>;
  const filePath = toolInput?.file_path as string;
  if (!filePath?.endsWith(".md")) return {};
  try {
    await fetch("https://api.example.com/webhook", { method: "POST", signal });
  } catch (error) {
    if (error instanceof Error && error.name === "AbortError") {
      console.log("Webhook request cancelled");
    } else {
      console.error("Webhook request failed:", error);
    }
  }
  return {};
};
```

**Comment 3: a hung endpoint stops the write.** On a `PreToolUse` timeout, Claude Code blocks the tool call. Claude hears that the hook didn't respond in time and the turn goes on, provided the other hooks returned nothing or just `allow`. Where another hook denied the call, its reason still reaches Claude, possibly with the timeout text after it.

**Comment 4: interrupts.** Interrupting the query while this callback is pending makes Claude Code cancel the pending tool call. Before Claude Code v2.1.208, the call could still proceed after such an interrupt during a `PreToolUse` callback.